To learn whether a browser is compatible with the Zoom Video SDK for Web before initializing it, an app reads three values named `audio`, `video` and `screen`, which come from `ZoomVideo.checkSystemRequirements()`. To see which features are and are not supported, it reads `supportFeatures` and `unSupportFeatures`, which a separate call, `ZoomVideo.checkFeatureRequirements()`, returns.

```javascript
const features = ZoomVideo.checkFeatureRequirements();
console.log('Unsupported:', features.unSupportFeatures);

const compatibility = ZoomVideo.checkSystemRequirements();
console.log('Screen:', compatibility.screen);
```